**Claude Desktop's SSH port tests**

Claude Desktop tests the SSH port of a remote machine by opening a connection to the port and closing it without sending anything. On a machine used for Desktop's SSH sessions, which run Claude Code remotely, these tests can show up in the SSH server's log as connections that close before any login. Entries of that kind can come from Desktop, although the pattern alone doesn't establish their origin.